**Two Layers of Instruction in Claude for Legal Plugins**

Anthropic's GitHub repository anthropics/claude-for-legal holds reference agents, skills and data connectors for legal workflows. Its CONTRIBUTING.md is a short set of notes for anyone who writes or edits a plugin there. The file is deliberately not a style guide; it keeps to the design principles that matter most for the quality of the output.

The starting point is structural. Each plugin ships with two layers of instruction:

1. `<plugin>/skills/<skill>/SKILL.md` describes, step by step, what one skill does. It is the narrow, task-specific scaffold.
2. `<plugin>/CLAUDE.md` holds the shared guardrails and the practice profile. It is the wide safety net for the whole plugin.

Among the guardrails in the second layer are "Scaffolding, not blinders," source-tag discipline, "verify user-stated legal facts," premise verification, a destination check, a cross-skill severity floor and a pre-flight citation banner.

The central principle assigns each layer a job: SKILL.md encodes the right behavior, and the CLAUDE.md guardrails catch what the skill missed. When a skill's correct output depends on a guardrail catching a mistake that the SKILL.md would have made, the guide calls it a "design smell." Its reasoning is that each rescue relies on the guardrail firing consistently, and that the rescue does not happen on a bad run, with a weaker model, with a terser prompt, or when a future editor reads only the skill text.

The principle does not license deleting the net. Contributors are told not to remove the shared guardrails from CLAUDE.md. In the guide's words, "The goal is a skill that doesn't need the net, not a plugin without one."